`startTyping` is a no-op in the web adapter of Vercel's Chat SDK, so a browser chat gets no typing indicator from it. In the Chat SDK × Claude Managed Agents quickstart, the response fills that role. `useChat` derives its `status` from the response, and the value stays at `"streaming"` from the moment the adapter opens the stream until the turn ends. The page therefore shows a working indicator across the whole research run. The durable progress signal is the agent's "on it" acknowledgment, a real `agent.message` prompted in `setup/agent-config.ts`.